**Identifying a document sent to a new session**

When a deployment's initial user message includes a document, three things about it can be read in Terraform: its title, where its data comes from, and any additional context about it for the model. These map to `title`, `source` and `context`, all read-only. The Anthropic Terraform provider groups them in the `document` block under `items.initial_events.user_message.content` of the `anthropic_beta_deployments` data source.

```text
document
  context   # additional context for the model
  source    # source of the document data
  title     # title of the document
```